A developer at a farm-equipment marketplace can't get a Google Cloud Storage bucket back onto its original default key, and attaching it to a Claude workspace keeps failing an `encryption` check. His instinct is to start over right away with a new bucket name and a clean folder.

One step comes before that. Under Enterprise Frontier Safeguards, a beta on Claude Platform, customer-owned storage on Google Cloud Storage must have the default key it had at activation each time it is attached. When the key can't be set back, or when a team wants to use another key, the first move is to contact the Anthropic account team.

He should make that contact before he registers a new bucket with a new name and before he applies a new setup file from a new empty folder.